**What the Compliance API calls Cowork sessions in Anthropic's cloud**

Cowork sessions can run in cloud environments that Anthropic manages, and Anthropic's Compliance API has a specific term for sessions of this kind. Two conditions define the category: the session is a Cowork session, and the environment where it runs is an Anthropic-managed cloud one. The API calls these "remote sessions", and the word `remote` appears in the path used to list them:

```
GET /v1/compliance/apps/sessions/remote
```